**Exception names for 402 and 403 in the Anthropic SDKs? Handling Claude linked billing refusals.**

The base names are `PaymentRequiredError` for a `402` and `PermissionDeniedError` for a `403`. These languages differ:

| SDK | `402` | `403` |
| --- | --- | --- |
| Ruby | `Anthropic::Errors::PaymentRequiredError` | `Anthropic::Errors::PermissionDeniedError` |
| Java, PHP | `PaymentRequiredException` | `PermissionDeniedException` |
| C# | `AnthropicPaymentRequiredException` | `AnthropicForbiddenException` |
| Go | `*anthropic.Error` | `*anthropic.Error` |

C# says "Forbidden" in its `403` class, unlike the others. In Go, check `StatusCode` on the one shared type. For linked billing, the beta that bills a request to a customer's linked Claude organization, read the error code after catching, since each class outside Go covers every error with its status.